The Deal Desk solution app, the finished reference for Anthropic's Claude Managed Agents workshop in anthropics/cwc-workshops, is started with one `bun` command line and then opened in a browser at http://localhost:3000.

```bash
bun install && bun dev
# open http://localhost:3000
```

Workshop prerequisites include an Anthropic API key with the Managed Agents beta enabled, and the app reads IDs that the provisioning scripts in `bin/` write into `.env`.